`CLAUDE_CODE_DISABLE_NOTIFICATION_PRESENCE_CHECK` affects the desktop notification sent by Claude Code's `PushNotification` tool. Set to `1`, it keeps that notification arriving while you are typing in the terminal or focused on it. The variable requires Claude Code v2.1.193 or later.

```bash
export CLAUDE_CODE_DISABLE_NOTIFICATION_PRESENCE_CHECK=1
claude
```

The tool's mobile push is a separate matter: Anthropic's servers can still suppress it when they detect that you are active.